Grace volunteers as the web person for a neighborhood book club. The club holds a few Zoom meetings a month, already has a small web server, and only wants a note when a recording is ready. She wonders whether she needs to keep a connection to Zoom open.

Probably not, going by the WebSockets skill in the partner-built Zoom plugin for Claude, part of Anthropic's knowledge-work-plugins repository. The skill recommends webhooks, which are one-time HTTP POSTs from Zoom to an endpoint, over WebSockets in three cases: when a simpler setup is preferred, when there is only a small number of event notifications, or when HTTP infrastructure already exists. It notes that webhooks need just an endpoint URL, while WebSockets need an access token and a connection. Grace has few events and an existing server, which matches two of those cases.